**Q: Navan plugin in Claude: I've heard it can act on expenses and not only read them. True?**

True, according to its listing in the Claude marketplace. Besides querying and analyzing Navan financial and travel data, the plugin is described as letting users "Take action on expenses (approving, rejecting, or requesting more info)."

That gives three named actions. A user can approve an expense, reject it, or ask for more information about it, and the listing says this is done via Claude. Among the tools the plugin lists are two with "update" in their names, `expense___admin_updateTransaction` and `expense___manager_updateTransaction`, although the listing gives tool names only and doesn't say which tool performs which action.